**Q: How can I see, while my Zoom App is running, which APIs the client actually supports and what context I'm in?**

Log what the Zoom Apps SDK reports at runtime. The Zoom plugin in Anthropic's knowledge-work-plugins repository shows two checks for this. Calling `await zoomSdk.getSupportedJsApis()` returns `supportedApis`, and the object returned by `await zoomSdk.config({...})` exposes `unsupportedApis`, `clientVersion` and `runningContext`:

```javascript
// Check supported APIs at runtime
const { supportedApis } = await zoomSdk.getSupportedJsApis();
console.log('Supported APIs:', supportedApis);

// Check what was unsupported after config
const config = await zoomSdk.config({...});
console.log('Unsupported:', config.unsupportedApis);
console.log('Client version:', config.clientVersion);
console.log('Running context:', config.runningContext);
```

These values help with specific errors. For `NOT_SUPPORTED`, look at the running context and `unsupportedApis`, and for `INTERNAL_ERROR`, look at the client version.